**Do Ruby file calls to Claude need a beta header?**

No beta header is needed to work with stored files on Claude Platform from Ruby, as long as the installed Anthropic Ruby SDK is version 1.64.0 or newer. That version number is the condition to confirm. The header is unnecessary because the Files API is no longer a beta feature, and on a qualifying SDK its operations (uploading, downloading, listing, reading metadata, deleting) all live under `client.files`.